"Once they're on the standard route, nothing can block them, right?" asks a product manager at a genealogy-research service that is taking a historical society out of its safeguards program.

The answer is no. Leaving Enterprise Frontier Safeguards (EFS) on Claude Platform doesn't guarantee that a customer's requests are accepted. The workspace without EFS, where the society's traffic is headed, can also refuse those requests once the customer's approval ends. For that reason the procedure for moving traffic opens with a check for refusals: the developer reviews how to serve customers without EFS before changing any routing. Next comes asking the society, if it holds its own bucket. Only then do the requests go through the workspace without EFS, with the society's user profile ID still included.